**Q: What happens when nobody knows how a bill should be shared among jobs? No job names on the lines, no guidance from the owner.**

For a split that is genuinely unknown, the ap-processor skill in Anthropic's small-business plugin tells Claude to do three things: code the whole bill to the most likely job, flag it as unsplit, and say so. The skill's coding rules explain the choice by comparing the two possible errors. A flagged single-job coding is fixable, since it is marked as needing attention. An invented split, such as a three-way division with nothing behind it, looks correct and never gets revisited.